# How to turn off a `--plugin-dir` plugin in Claude Code

A plugin passed to Claude Code with the `--plugin-dir` flag is a session-only plugin. In a terminal session, an enabled session-only plugin shadows a marketplace plugin or a skills-directory plugin (one under `~/.claude/skills/` or `.claude/skills/`) that has the same manifest name, which means it loads in that plugin's place. You may want the other copy back, and you may be unable to drop the flag because a parent process passes it for you. A settings entry handles both situations.

1. Find the plugin's manifest name, the `"name"` value in its manifest. This guide uses `hello-plugin`.
2. Build the plugin's id by appending `@inline` to that name, which gives `hello-plugin@inline`.
3. Set that id to `false` under `enabledPlugins`. Any settings file will do.

```json
{
  "enabledPlugins": {
    "hello-plugin@inline": false
  }
}
```

4. Run `/reload-plugins` in the session, or start a new session.

Once disabled, the session-only plugin no longer shadows anything. If a marketplace copy or a skills-directory copy named `hello-plugin` is enabled, Claude Code loads that copy instead.

Take the name from the manifest, because name conflicts are decided by comparing manifest names. A `--plugin-dir` plugin named `hello-plugin` replaces `hello@example-marketplace` when the marketplace plugin's manifest also says `"name": "hello-plugin"`, and the entry above is still the one that stops it.